**Creating and listing the values of a project tag key (Go)**

To create a value under an organization's project tag key, POST to /v1/organizations/apps/project_tag_keys/{project_tag_key_id}/values. A GET on that path lists the key's values. In the Anthropic Go SDK both operations need the tag key's ID, and they are the beta methods `New` and `List` of the nested service `client.Beta.Organization.Apps.ProjectTagKeys.Values`.

```go
var newParams anthropic.BetaOrganizationAppProjectTagKeyValueNewParams
value, err := client.Beta.Organization.Apps.ProjectTagKeys.Values.New(ctx, projectTagKeyID, newParams)
// value: *anthropic.BetaProjectTagValue

var listParams anthropic.BetaOrganizationAppProjectTagKeyValueListParams
page, err := client.Beta.Organization.Apps.ProjectTagKeys.Values.List(ctx, projectTagKeyID, listParams)
// page: *pagination.PageCursor[anthropic.BetaProjectTagValue]
```

The params variables are shown empty to display their types.